`--max-tokens`, a flag of `ant messages create` in the Claude API's `ant` CLI, is spelled with a hyphen, while the matching Messages API body field is `max_tokens` with an underscore. `--model` maps directly to `model`. The third flag is singular: `--message` is given one object with `role` and `content`, whereas the raw JSON body holds a `messages` array.

```bash
ant messages create \
  --model claude-opus-5-6 \
  --max-tokens 1000 \
  --message '{role: user, content: "Define net metering."}'
```